**Q: My Claude Code session has gotten really long. How can I see what's taking up room and shrink it without leaving the session?**

Two commands handle this from inside the Claude Code session. Run `/context` to see what is currently consuming the context window. Then run `/compact`, which replaces the conversation history with a summary.

`/compact` accepts optional instructions, in the form `/compact [instructions]`, that focus the summary on what you specify:

```text
/compact focus on the auth refactor and the failing tests
```

For an empty context with no summary, use `/clear`, which starts fresh and saves the previous session so that you can resume it with `/resume`.